**`subscriptions/listen` is opt-in per notification type**

`subscriptions/listen`, the Model Context Protocol (MCP) RPC that opens a long-lived notification channel, delivers only what the client asks for. SEP-2575 (Final, created 2025-06-18) says the client MUST explicitly opt in to each notification type in the required `notifications` field. If a field within `notifications` is omitted or set to `false`, the server MUST NOT send notifications of that type. This SEP is a historical record of the accepted design, with the current MCP specification as the authority.